Messages that are about to be dropped in favor of a summary may seem safe to trim or rewrite while the summary is being produced. They are not: the turns that remain are verified against those messages in the state they had at the moment the compaction request went out, even though later requests omit them. Leave them untouched while the conversation continues. The rule belongs to on-demand compaction in the Claude API (beta `compact-2026-09-04`), where a `compaction` block stands in for the earlier history.